Inside a drag-and-drop automation tool, a greenhouse owner who codes on weekends is wiring up an agent that reviews watering schedules. The tool offers only a generic web-request block with boxes for address, headers and body, and she is unsure what belongs in the headers box besides her credentials.

She is calling Claude Managed Agents, Anthropic's hosted agent harness, over raw HTTP. It is in beta, so every request to a Managed Agents endpoint needs this beta header:

```
anthropic-beta: managed-agents-2026-04-01
```

Each block that calls such an endpoint gets the line, including blocks she adds later. One exception applies: when the documentation page for the particular feature she is calling gives other header instructions, those instructions replace this default. Checking that page before copying a block tells her which header to send.